A rule's `workspace_id`, a tagged ID of the form `wrkspc_...`, ties tokens minted through Claude Platform's Workload Identity Federation to one workspace. That workspace's quota, billing and rate limits apply to tokens minted under the rule. Two conditions restrict the value: the workspace must be in the same organization, and the service account that the rule targets must be a member of it. The field is required on create unless `applies_to_all_workspaces` is true.